**Q: I'm new to the Claude Compliance API. What does the "Sessions" group of endpoints actually cover?**

The Sessions endpoints live under `/v1/compliance/apps/sessions` and deal with two kinds of sessions: local sessions and remote sessions. There are five endpoints in the group, and every one of them uses the GET method:

```
GET /v1/compliance/apps/sessions/local
GET /v1/compliance/apps/sessions/local/{local_session_id}
GET /v1/compliance/apps/sessions/local/{local_session_id}/messages
GET /v1/compliance/apps/sessions/remote
GET /v1/compliance/apps/sessions/remote/{claude_remote_session_id}/messages
```

Three of them serve local sessions: one lists them, one retrieves a single session, and one reads a transcript. The other two serve remote sessions, with one for listing and one for retrieving a transcript.